Grace runs a market stall and logs the day's takings in a tile Claude made for her iPhone. She noticed that the total stays readable while the phone is locked, and she expected it to be hidden.

Two things must line up in custom widgets made with Claude for iOS, which are in beta on the Pro, Max, and Ultra plans. First, Claude tries to mark values such as money, health, and messages as private. Second, iOS hides the marked values on a locked device only if Lock Screen Widgets is turned off in Settings > Face ID & Passcode.

Grace should turn off that iOS setting. It isn't a guarantee, because Claude can miss some values when it marks them as private, so she should lock the phone and check whether the total is hidden.